Anthropic's healthcare solutions page, at claude.com/solutions/healthcare, presents Claude to healthcare organizations under the heading "Transform healthcare from insight to action." Its central claim is that Claude helps these organizations move faster without sacrificing accuracy, safety, or compliance. The page describes Claude as a "thinking partner" and says that teams ranging from health startups to enterprise organizations innovate faster with it. The promised result is less administrative work and more time with the people an organization serves.